**Q: I've heard that serious RAG systems must split text by meaning and that anything simpler is a toy. Is that true for a pipeline with Claude on Vertex AI?**

That overstates it. Splitting by meaning is called semantic-based chunking, and it is the most sophisticated way to chunk documents for RAG (Retrieval Augmented Generation). It typically involves three steps: breaking text into sentences, using NLP (natural language processing) techniques to measure semantic similarity, and grouping related sentences into coherent chunks.

Semantic-based chunking can produce the highest quality chunks, but it is computationally expensive and more complex to implement. For most applications, the simpler approaches, such as size-based or structure-based chunking, work well enough.